`joinMeeting` is the `useCallback` function in the React pattern of the Zoom plugin's Component View skill (anthropics/knowledge-work-plugins). It returns early if `clientRef` (the Zoom client) or `containerRef` (the container div) is empty. Otherwise it fetches `signature` and `sdkKey` from the backend, awaits `init()`, then awaits `join()`. Success sets the `isJoined` state, and a caught error goes into an error state.

```tsx
const joinMeeting = useCallback(async () => {
  if (!clientRef.current || !containerRef.current) return;
  try {
    const { signature, sdkKey } = await fetchSignature(meetingNumber);
    await clientRef.current.init({
      zoomAppRoot: containerRef.current,
      language: 'en-US',
      patchJsMedia: true,
      leaveOnPageUnload: true,
    });
    await clientRef.current.join({
      signature,
      sdkKey,
      meetingNumber,
      password,
      userName,
    });
    setIsJoined(true);
  } catch (err) {
    setError(err instanceof Error ? err.message : 'Failed to join');
  }
}, [meetingNumber, password, userName]);
```